A field office runs stricter outbound rules than headquarters, and its lone IT specialist is deciding what the Claude Desktop application itself must be able to reach for Claude for Government. He had planned to open access for web browsers alone.

Claude Desktop on every device must be allowed to reach the Claude for Government host. That host carries two kinds of app traffic: the app's configuration and model inference. It is the same domain name that the agency uses to access Claude for Government, and the Anthropic representative can confirm it if he is unsure.

He allows the host by name, since Claude for Government publishes no IP addresses for it, over HTTPS on port 443. The rule has to cover every device in the field office that runs the app.